# Troubleshooting: an MCP App is missing from the Artifacts page in Claude

**Symptom.** You marked one of your connector's tools as a global entry point, the mark that lets people open your MCP App from the **Artifacts** page (claude.ai/artifacts) without asking Claude. No tile appears, and nothing shows up in the page's **New** menu.

**Why there is no message.** Claude reports no error when it leaves an app off that page, so you have to work through the conditions yourself.

**First step.** Refresh the tools list. Open claude.ai/customize/connectors/yours, select the connector, open the three-dot menu and click **Refresh tools list**. Without this, an entry point change can take up to about two hours to appear.

**Then check, among the other conditions:**

1. *The tool.* In the server's `tools/list` result, `_meta["openai/ui"].entrypoints` must include `{ "type": "global" }`, and `_meta.ui.resourceUri` must point to a `ui://` resource.
2. *The connector.* A local server does not qualify. The connector must be remote, and it must either carry the Verified label in the directory or be a custom connector.
3. *The account.* You need the unified Claude experience, which combines chat and Cowork. A message box that lets you pick **Chat** or **Cowork** means your account lacks it.
4. *Your own settings.* You must have connected the connector, left it turned on, and not set the tool to **Blocked**.
5. *The organization.* It must have access to entry points. To test this, refresh the tools list and reload Claude on the web. When none of your apps is listed although every other condition holds, your organization may not have access.

The account and organization checks apply to each user separately, including you while you test.